`stop_reason` says why Claude stopped, and an MCP (Model Context Protocol) client that calls Claude should check it so that a cut-off reply (`max_tokens`) or a refused one (`refusal`) is not mistaken for a complete answer. A second safeguard is a cap on the tool loop, which makes a query that never settles still return. In the Python MCP tutorial client the cap is `MAX_TOOL_TURNS`, set to 10, and you can adjust it to allow more or fewer rounds of tool calls per query.